When all the Developer API keys made for one Claude Platform workspace become archived within seconds, and organization-scoped keys can no longer act in it, the behavior matches an archived workspace. Reversing the step isn't possible. Before archiving a workspace, check which applications depend on its keys or direct their organization-scoped keys to it.